**Onboarding memo: who runs the tool loop in your Claude application?**

Before building an inventory assistant in Python on `claude-opus-5-6`, decide which component drives the agentic loop, the cycle of receiving `tool_use` blocks, running tools and returning `tool_result` blocks. Claude may request several tools in one response, which is called parallel tool use.

The choice of API comes first. On the Claude API, Claude Platform on AWS and Claude Models on Google Cloud (Anthropic managed), parallel tool use covers all models in two forms: available through the Messages API, and in beta through Managed Agents.

Next is how much to write by hand. The SDK's tool runner is an abstraction that automatically manages the agentic loop, wraps errors and provides type safety.

A hand-written loop on the Messages API needs an execution policy. If `update_stock` has to finish before `print_label`, running the batch in sequence and stopping when a call first fails is valid, provided each call that never ran gets a `tool_result` with `is_error: true`.

Such a loop can also report how much batching occurs. Keep the Message objects from `client.messages.create` in a list named `messages`, then average the `tool_use` blocks over the responses that have any:

```python
tool_call_messages = [
    msg for msg in messages if any(block.type == "tool_use" for block in msg.content)
]
total_tool_calls = sum(
    len([block for block in msg.content if block.type == "tool_use"])
    for msg in tool_call_messages
)
avg_tools_per_message = (
    total_tool_calls / len(tool_call_messages) if tool_call_messages else 0.0
)
```

The 0.0 fallback prevents division by zero when `tool_call_messages` is empty, and a value over 1.0 is expected when parallel calls work.